# How to Diagnose a Failing Zoom REST API Call

The common-errors reference in the rest-api skill of the partner-built Zoom plugin (anthropics/knowledge-work-plugins on GitHub) lays out seven quick diagnostic steps. Work through them in this order.

1. **Look at the HTTP status code.** It tells you the category of the error: authentication, validation or server.
2. **Read the error message.** The `message` text in Zoom's response supplies the specific details.
3. **Note the Zoom error code.** This number, returned in the `code` field of the response body, maps to a specific issue.
4. **Verify authentication.** Confirm two things: that the token is valid, and that the scopes are present.
5. **Check rate limits.** Monitor the `X-RateLimit-Remaining` response header.
6. **Test with Postman.** Sending the call from Postman isolates whether the fault is in your code or in the API.
7. **Check Zoom's status.** Visit status.zoom.us.

The first three steps use only what the failed response already contains. A typical error body shows the two fields that steps 2 and 3 rely on:

```json
{
  "code": 300,
  "message": "Request Body should be a valid JSON object."
}
```

For step 5, the plugin's reference reads the header in JavaScript like this:

```javascript
const remaining = response.headers.get('X-RateLimit-Remaining');
```

Steps 6 and 7 move outside your application. Postman repeats the request without your code in the path, and the status page covers the possibility that the trouble is on Zoom's side.